Rough pixel estimates of field positions on a scanned PDF form become precise coordinates by cropping the page image around each field with ImageMagick. To refine a "Name" field estimated near (100, 150), the example command is:

```bash
magick images_dir/page_1.png -crop 300x80+50+120 +repage crops/name_field.png
```

The general form is `magick <page_image> -crop <width>x<height>+<x>+<y> +repage <crop_output.png>`, and `convert` with identical arguments is the alternative to try where `magick` is missing. The pdf skill's FORMS.md in anthropics/skills calls this step zoom refinement and marks it as critical for the accuracy of Approach B.